400 KB is the most that any one file contributes to a size, a cap that keeps a binary sitting in a test folder from making up most of a system. The cap is part of how the Code Modernization plugin's early-access live progress pane measures code: it counts bytes of source for units read directly off the tree, and lines wherever the plugin's map supplied them.